Dialogue files for a role-playing game vary enormously in length, and the localization tool that feeds them to Claude learns that a batch is too big only when the Claude API answers with a 400 `invalid_request_error` ("prompt is too long"). The developer then splits the batch in half and resends it.

The token counting API offers a check that comes first. Called before the messages go to Claude, it gives an estimate of how many tokens they will use. The tool can compare that estimate with the model's context window, which is up to 1M tokens depending on the model, and split the batch before sending. The comparison should leave room for the translation too, because the window holds Claude's new output along with the input. The count is an estimate of usage, not an exact figure.